**Q: I keep seeing "MCP" mentioned around Claude. I assumed it was a closed, Claude-only plug-in format. Is that what it is?**

No. MCP stands for Model Context Protocol, and it is an open standard for connecting AI assistants to the external systems where data lives. Anthropic's guide "Skills explained" (March 5, 2026) names content repositories, business tools, databases and development environments as examples of those systems. The guide describes MCP as creating "a universal connection layer between AI applications and your existing tools and data sources." Claude takes part as an MCP client, which is the side that connects to MCP servers in order to reach the data and capabilities that they expose.